A pottery studio sells mugs through Shopify and collects payment through Stripe, and both are connected. The owner fears that a combined revenue figure will come out about twice what she really earned.

Her fear matches a known failure that the report-builder skill in Anthropic's Small Business plugin checks for before results are shown: double-counting. A Shopify order and its Stripe settlement are one sale, recorded once as an order and once as a payment. Adding the two sources together would count that sale twice. When both sources are connected, Claude picks one of them as the revenue source and notes which one it chose. The studio owner can then see where her revenue number came from.